Why does a plain retry fail to get more text from Claude once its turn is complete? Claude has already determined that it's done, and a Messages API request that hands back the same completed or empty response gives it nothing new to act on. The conversation has to be modified in some way before a retry is worthwhile. This applies to responses whose `stop_reason`, the field reporting why generation stopped, is `"end_turn"`.